Two search problems land on a law librarian's desk in one afternoon. A partner wants cases about a doctrine, however the courts happened to phrase it. An associate remembers a specific phrase from an opinion and wants the cases that use those very words.

Both requests fit Descrybe Legal Engine, a plugin in the Claude marketplace for U.S. primary law. Its Descrybe Connector gives Claude access to legal research tools and can search cases in two ways: by legal concept or by exact wording. The tools named on the listing include `search_cases_by_concept` and `search_case_text`.

For the partner, the librarian asks Claude to search by the legal concept. For the associate, she supplies the remembered phrase and asks for a search on the exact wording.